**Q: Our analysts only look at alerts above a certain severity. Could an AI agent cover everything, and what would make that work?**

According to Anthropic's post "Preparing your security program for AI-accelerated offense", a well-scoped triage agent can deliver first-pass triage at 100% coverage. It investigates every alert, where humans might look only at those above a given severity threshold, and produces a structured disposition that a human can accept, reject or escalate. Anthropic names three parts of the mechanism that makes this work. Give the model a minimal tool set (query, think, report), let it choose its own investigation strategy, and measure the output against operational metrics.